**My Claude Design project's CLAUDE.md came over in the move, so I assumed Claude would keep obeying its rules. Why isn't it?**

The CLAUDE.md file, which holds your project rules, moves from standalone Claude Design along with the project, but Claude doesn't follow it automatically there. Either state the rules in the chat or ask Claude to read the file.

Be explicit about scope as well. When the moved project has several pages, name the one you want changed. If pages share a style or script file, a change to that file shows on all of them, so a tweak meant for one page can appear elsewhere.